**When Claude runs a script to crunch my CSV with the code execution tool, everything's wiped the moment the response returns, right?**

That assumption is mistaken. The code execution tool (`code_execution` on the Claude API's `/v1/messages` endpoint) runs in persistent containers, which makes it a stateful feature. Container data is retained for up to 30 days.

For that reason the tool is marked "No" for zero data retention, under both Legacy ZDR and Enterprise Frontier Safeguards (EFS ZDR, in beta), and "No" for HIPAA readiness. Programmatic tool calling is built on the same code execution containers and has the same ratings, with data retained up to 30 days. Under HIPAA readiness, keep protected health information (PHI) out of code execution even if the request succeeds.